**Checking whether Claude Code recognized a mod as the organization's**

After deploying a mod (a code-running plugin) through managed settings, an administrator needs to know whether it really runs ahead of users' mods on a given machine. The answer is the tier printed beside `hooks module acme-guard@acme-tools loaded`. Success looks like `tier prepend`. Seeing `tier user` means Claude Code ranked it among users' mods, and the message `prependPlugins names acme-guard@acme-tools, which is not an enabled managed plugin with a hooks module; skipped` appears with it. These lines are in the debug log of a session launched on that machine with `claude --debug`.